Claude Platform on AWS serves the beta Remove a Telemetry Destination Workspace endpoint at `aws-external-anthropic.$AWS_REGION.api.aws`. The curl call is signed with SigV4 through `--aws-sigv4` and `--user`, passes the session token in `x-amz-security-token`, and includes an `anthropic-workspace-id` header. It removes `$WORKSPACE_ID` from the workspace list of the telemetry destination `$DESTINATION_ID`.

```bash
curl https://aws-external-anthropic.$AWS_REGION.api.aws/v1/organizations/telemetry_destinations/$DESTINATION_ID/workspaces/$WORKSPACE_ID \
    -X DELETE \
    -H 'anthropic-version: 2026-10-21' \
    --aws-sigv4 "aws:amz:$AWS_REGION:aws-external-anthropic" \
    --user "$AWS_ACCESS_KEY_ID:$AWS_SECRET_ACCESS_KEY" \
    -H "x-amz-security-token: $AWS_SESSION_TOKEN" \
    -H "anthropic-workspace-id: $ANTHROPIC_AWS_WORKSPACE_ID"
```